**Q: We have custom rate limits for Claude Sonnet 5.5. Does Claude Sonnet 5.6 get a separate pool, and can we flip all our traffic over at once?**

On the Claude API there is no separate pool: Claude Sonnet 5.6 and Claude Sonnet 5.5 share their rate limits, and that sharing covers any custom limits you have. Flipping everything at once is a different matter. Claude Sonnet 5.6 has a ramp limit of its own, apart from the shared rate limits. For a heavy workload, shift traffic from Claude Sonnet 5.5 to `claude-sonnet-5-6` in stages instead of cutting over in a single step.